API account holders looking for a way to let Claude reach MCP servers on their own private network were offered a research preview on May 19, 2026. That day the Claude changelog published an entry, tagged Beta, introducing the feature under the name MCP tunnels. Anthropic stated in that entry that the preview is gated, so access to MCP tunnels must be requested before the feature can be used.